**If a tool call stays open for minutes, Anthropic must be storing it somewhere. Doesn't that rule out zero data retention?**

It doesn't. Async tools on the Claude Messages API are eligible for zero data retention (ZDR), subject to restrictions that apply to Covered Models. Used without a message thread, the feature adds no storage of its own.

The API reads the state of a call only from the conversation, and it keeps no connection open during a wait. Your application runs the work, tracks which calls are running and sends each result when it's ready. Message threads are the exception: a thread isn't ZDR eligible, and its own retention applies to the whole conversation, running calls included.